How large should the limit be when asking for a conversation summary through on-demand compaction (Claude API beta, header `compact-2026-09-04`)? For a model that produces lengthy summaries, a call that runs out of room returns none. The minimum to set is 16,000 tokens in `max_tokens`. It rises to 64,000, with a streamed response, when the effort level is `xhigh` or `max`. Both figures are the guidance for Claude Opus 5.6 (`claude-opus-5-6`).